Only one URL stays on your public, allowlisted host when backend OAuth calls use an MCP tunnel on Claude Platform (research preview): `authorization_endpoint`, set to `https://<your-allowlisted-host>/authorize`. The rest name the tunnel host. `issuer` is `https://auth.<tunnel-domain>`, `token_endpoint` is `https://auth.<tunnel-domain>/token`, and `registration_endpoint` is `https://auth.<tunnel-domain>/register`. The document also lists `"code_challenge_methods_supported": ["S256"]`. Your authorization server publishes all of these values in its `/.well-known/oauth-authorization-server` response.